Back from four months of leave, Samir takes over a choir-rehearsal scheduling assistant built on the Claude API. His plan for catching up was to ask colleagues what they remember changing on the platform while he was away.

A dated record already exists. The Claude Platform Release Notes list changes with their dates, including added or changed models, features, parameters and defaults. Samir can start at the day he left and read forward, noting entries that touch the model or parameters his assistant uses. Changed defaults matter for any setting that his code leaves unset.

He can read the page as Markdown, since docs URLs ending in `.md` return that format:

```bash
curl https://platform.claude.com/docs/en/release-notes/overview.md
```

An agent doing this for him would first use the Claude Platform docs MCP server, whose tools include `get_doc`, and turn to `curl` if those tools are unavailable or a call fails.